**A colleague told me Claude can "script" our tools instead of requesting them one by one. What does that mean in practice?**

Your colleague is describing programmatic tool calling on the Claude API. A supported model, such as `claude-opus-5-6`, writes code that invokes your tools from inside a code execution container, so each call no longer needs its own round trip through the model.

Two gains follow. Workflows that use several tools finish with lower latency, and they consume fewer tokens, because the code can filter or process the data before any of it enters the model's context window. The feature depends on the code execution tool at version `code_execution_20260120` or later.